**`Invalid URL` from WebFetch before Claude Code v2.1.268**

Before v2.1.268, Claude Code's WebFetch tool reported a generic `Invalid URL` error when Claude called it with a URL whose hostname has no dot, such as `http://localhost:3000` or `http://wiki/`. From v2.1.268 on, those URLs get a specific message: `WebFetch cannot fetch localhost or other hostnames without a dot. To reach a local server, use Bash with curl instead.`